**Disabled session-only plugins don't shadow in Claude Code**

A session-only plugin in Claude Code, such as one passed with `--plugin-dir`, replaces a same-named marketplace or skills-directory plugin while it is enabled. Once disabled, it stops shadowing. After you set its id to `false`, as in `"enabledPlugins": {"hello-plugin@inline": false}`, Claude Code loads the marketplace copy or the skills-directory copy (a plugin under `~/.claude/skills/` or `.claude/skills/`) instead.